**Capital letters in the hostname and the vault token still arrives**

Someone types a hostname with capitals when saving a credential, a colleague declares the same MCP (Model Context Protocol) server in lowercase on the agent, and Claude Managed Agents still injects the token. The same holds when only one of the two URLs spells out the default port or ends in a slash. These differences are harmless because the `mcp_server_url` comparison is normalized, not byte-for-byte: default ports and trailing slashes are removed, and scheme and host are lowercased. Path, subdomain and non-default port must still agree.